**Which workspaces a federation rule covers in Terraform**

Coverage of a federation rule builds up one workspace at a time in the Anthropic Terraform provider. The `workspace_id` on the `anthropic_federation_rule` supplies one, and every `anthropic_federation_rule_workspace` resource adds another. You might destroy one of those resources and find the rule still enabled in that workspace. That happens when `applies_to_all_workspaces` is `true`: the rule then covers all workspaces, and adding or removing such a resource changes nothing but the contents of `workspace_ids`.